A nursing student uses Claude in her laptop browser to study and wants it on her iPhone for the bus ride to clinical placements. Money is tight, and she assumes the phone version is reserved for paying subscribers or carries its own price.

Neither is the case. The Claude iOS app, launched by Anthropic on May 1, 2024, is free to download for all Claude users. Anthropic called this open access: users across all plans, including Pro and Team, can download the app free of charge. To get it, she finds Claude on the Apple App Store and downloads it there. A classmate who pays for Claude Pro gets the app the same way, also without a download charge.